Three optional fields on the Compliance API activity `org_ip_restriction_updated` (from `GET /v1/compliance/activities`) describe an individual range on the organization's IP allowlist:

- `ip_range`: the affected range as it is after the change, e.g. "192.0.2.0/24". Absent when the change was not to an individual range, and for activities recorded before the field was added.
- `previous_ip_range`: the range before the change. Absent unless the range itself was changed.
- `ip_range_active`: true if active, false if saved but inactive, after the change. Absent when the change did not turn the range on or off.